**Show it once, but accumulate all of it**

A streaming client usually does two things with each delta, the small increments of a response: it adds the delta to the content block, and it renders the delta for the user. With Resumable Messages (beta on Claude Platform), output can repeat in a stream. Keep adding all deltas to the block. Withhold a delta from the screen when you already showed that output and the delta has `replayed: true`.